# Code review: closing the `@` gap in a Claude Code hook setup

**The change under review.** A team has a `PreToolUse` hook, which runs before Claude uses a tool, to control what Claude reads. They noticed that a file mentioned as `@build/output.js` entered the conversation without the hook running. The proposed fix adds `CLAUDE_CODE_DISABLE_FILE_MENTIONS` with the value `1` to the project settings.

**Comment 1: the diagnosis holds.** When Claude Code includes a file referenced with `@`, it makes no tool call, so `PreToolUse` hooks have nothing to run on. If you rely on them for read control, you must block specific paths or stop `@` from including files.

**Comment 2: wrong location.** Claude Code ignores this variable in project settings, and in local settings too. Move it to the `env` block of user settings or managed settings, or set it in the shell:

```bash
export CLAUDE_CODE_DISABLE_FILE_MENTIONS=1
```

**Comment 3: check versions.** The variable needs Claude Code v2.1.299 or later.

**Comment 4: know the reach.** Once it is active, `@` file and directory references in messages stop including content, even for paths your hook doesn't check. Claude is handed the paths with a note to read them through its file tools, and matching hooks run before it opens one with a tool such as `Read`.

**Comment 5: a narrower option.** If the aim is only to block a few known paths, add a `Read` deny rule for them. Claude Code won't include any file that the rule matches.